**Q: Since 3.5 is a higher number than 3, I take it voyage-4-large is what came after voyage-3.5?**

The lineage follows the tier, not the version number. Among Voyage AI's text embedding models, `voyage-4-large` came after `voyage-3-large`, and `voyage-3.5` is the predecessor of plain `voyage-4`.

| Previous generation | Latest generation |
| --- | --- |
| `voyage-3-large` | `voyage-4-large` |
| `voyage-3.5` | `voyage-4` |
| `voyage-3.5-lite` | `voyage-4-lite` |
| `voyage-code-3` | `voyage-code-4` |

All four older models have a 32,000-token context length and produce 1024-dimensional vectors by default, with 256, 512 and 2048 also offered. For each model's lifecycle status and recommended replacement, check "Model deprecations, lifecycle states, and support" in the MongoDB documentation.